**This one has me confused. I'm restoring a database backup of self-hosted Claude Managed Agents on Kubernetes, and Helm reports a failure, yet the servers are ready. Where do I look?**

If the failing command is the server-chart deployment that starts the old release's server, look at the dispatcher's environment key:

```bash
helm upgrade cma-server kubernetes/server/chart --namespace cma-server -f cma-server-values.yaml --wait
```

The dispatcher is the component that manages sandboxes, and its environment key might be newer than the backup. A restore returns environment keys to their state at backup time, so any key created afterward is gone from the restored database. When this command fails although the servers are ready, that key is the thing to check.